Rehearsal scheduling for a regional orchestra is handled by an agent that recently moved to Claude Fable 5.2. To test whether the agent keeps its reasoning across turns, a volunteer developer reused an older snippet with thinking type `enabled`, attached `block_binding`, and received a 400 from the Claude API.

The type is the cause: on Claude Fable 5.2, `enabled` is a 400. `block_binding` is the beta control for preserved thinking, the check that a replayed `thinking` block matches the conversation that produced it, and on models that run this check it goes with `adaptive`:

```http
POST /v1/messages
anthropic-beta: thinking-binding-controls-2026-08-01

{"thinking": {"type": "adaptive", "block_binding": {"prefix_mismatch_behavior": "drop_block"}}, ...}
```

The agent's production calls send no `thinking` key at all. Claude Fable 5.2 already runs such requests with adaptive thinking, so naming it in the test matches the mode those calls use.